Prompt caching is the Claude API feature to use when the same context appears in request after request, and applying it to that repeated context lowers the number of credits an application consumes. Model selection works alongside it: choosing a model that fits each task also uses fewer credits. Both techniques help the monthly API credits included with a Claude Max, Ultra, or Team plan last longer.